The Smartsheet MCP Connector for Claude, which links Claude conversations to work stored in Smartsheet, was used for action as well as for questions. Smartsheet reported that 48% of its usage went beyond querying data: users created sheets, updated rows and flagged risks through Claude. Drew Garner, SVP of AI & Data Platform at Smartsheet, said: "That's not chat. That's execution." Users also found 27 distinct capabilities of the connector through natural conversation alone, with no documentation or training.